`BUN_JSC_structureHeapSizeInKB=524288` is a variable that Claude Desktop sets for SSH remote sessions on Linux hosts where `vm.overcommit_memory` is `2`, so that Claude Code reserves less memory. A launcher on that host must pass the variable on. If the launcher runs its own copy of Claude Code, or locates Claude Code itself, set the variable in the launcher before updating that copy.